A university lab keeps its telescope data pipeline on a campus Git server. The server's HTTPS certificate was issued by the campus's own signing authority, not a public one. A research engineer has listed the host for agent use and wonders whether anything remains.

One step does. On self-hosted Claude Managed Agents, a Git host that uses a private certificate authority requires that authority to be trusted as part of allowing the host.

The full sequence has four steps. First, list the host under `git.allowed_hostnames` in the settings file, with any pushable branches under `git.allowed_push_refs`. Second, if the hostname resolves to a private address, add it to `git.private_hostnames` without a port when you control its DNS records, or use the IP address when you don't. Third, trust the private certificate authority. Fourth, apply the change.